When a user asks for fresh content, or when a page changes quickly, a cached copy may not be what a Claude API application wants from the server-side web fetch tool. Those are the only cases that call for skipping the fetch cache. Web fetch versions from `web_fetch_20260309` onward support the bypass, and the setting that requests it is `use_cache: false`.